An integrator signs in to a protected MCP server from the MCP Inspector CLI. Her OAuth app's registered redirect address differs from the one the Inspector sends, so she tries her dev machine's public hostname, and the Inspector rejects it.

In the CLI and TUI clients, `--callback-url <url>` sets the redirect URI sent to the authorization server. The default is `http://127.0.0.1:6276/oauth/callback`. The fallback is `MCP_OAUTH_CALLBACK_URL`, which the experimental `mcpdo` connection client also reads.

The host must be loopback: `localhost`, `127.0.0.1` or another `127.x.x.x` address, or `[::1]`. The local callback listener receives the authorization code over plaintext `http`, so every other host is rejected, and no flag overrides the rule. She registers a loopback address and passes it:

```bash
mcp-inspector --tui --callback-url http://localhost:6276/oauth/callback
```